A freight company's dispatch bot makes the model call its route lookup function on every request. It worked on Claude Sonnet 5, but pointed at `claude-sonnet-5-6`, every call fails, and so does the step that counts tokens beforehand:

```text
tool_choice: type "tool" and "any" are not supported for this model.
```

The bot relies on forced tool use, meaning a `tool_choice` of type `any` or `tool`. Claude Sonnet 5.6 doesn't support it and returns a 400 error, including on the token counting endpoint, which explains the second failure. Code migrating from Claude Sonnet 5, Sonnet 4.6, Sonnet 4.5, Sonnet 4, Haiku 5.5 or Haiku 4.5 is affected.

The developer should search both the message requests and the token counting requests for those two types, send `tool_choice: {"type": "auto"}` instead, and state in the prompt when the route lookup should be used.